**Q: Newbie here! My Claude-powered app sorts tickets into categories, and I already know the right category for each test ticket. Do I still need another model to grade the answers?**

No, this is a case for plain code. When grading an eval of a Claude-powered application, prefer a programmatic check wherever one exists, and comparing the output with a known label is one:

```python
passed = output.strip() == expected_category
```

The alternative is an LLM grader, a model asked to judge each output. Those are convenient and usually reasonable, but they can be gamed and can fixate on surface features. Save them for qualities that no programmatic check covers, and review graded examples before locking in their rubric.